How often does anyone test the connection between Claude and the company's bucket? A developer writing the runbook for a car-rental upsell assistant has left that line blank, and he is tempted to write "if the check passes, everything works."

For customer-owned storage with Enterprise Frontier Safeguards (EFS, in beta), Anthropic checks buckets at two points. One check happens before a workspace first uses the bucket. The other runs once a day and covers each bucket that a workspace uses, plus each bucket showing **Draining**, the status of a bucket that a workspace used before and none uses now.

His draft sentence overstates the result. The daily check can pass while the bucket's IAM roles for Transcripts and Safety Cases fail. The runbook should record both check times and note that a daily pass doesn't prove those roles work.